Every hour, a cleanup job for a museum's exhibit-research tool finds agent runs that have gone quiet, tells each to stop, and then scans the event history for proof. For runs that ran out of spending allowance, the request succeeds but the proof never shows up, so the job retries forever.

Claude Managed Agents behaves this way by design. When a session is paused at its session budget, with all threads paused at the cap, a `user.interrupt` is accepted and ignored. It does not appear in the event list and changes nothing, so this Python call will not show it:

```python
events = client.beta.sessions.events.list(session.id)
```

The job should skip sessions that report `stop_reason: budget_reached` instead of interrupting them. To let such a session continue, raise the cap above the consumed list cost or remove the budget. Removal can never be reversed.